`<medical_guidance>` blocks, Anthropic's medication dosing text for Claude API system prompts, carry a scope statement in the versions for Claude Sonnet 5.6, Claude Haiku 5.5, Claude Sonnet 4.6 and the nine-model group that includes Claude Fable 5.1, Claude Opus 5.5 and Claude Sonnet 5.5. The statement sets two conditions. The person must explicitly say that the medicine is for a child, and the person must not be a healthcare professional asking for work. The child-dosing rules in those versions apply only when both conditions hold.